**Q: MYOB is my ledger, so the report-builder skill can show my cash position from it, can't it?**

It can't. The report-builder skill in Anthropic's Small Business plugin lists three hard limits of MYOB that are worth stating in the report, and cash is the first. MYOB gives receivables and payables but no bank or cash balances, so the skill tells Claude to say that a cash position is unavailable rather than substitute accounts receivable.

The second limit is customer contact detail: MYOB supplies names and balances only. The third is history. Reporting covers the current financial year and the prior two, so a four-year comparison is declared unavailable instead of being shown as a short series that looks complete.